A theater company's designer hands over lighting-cue instructions as a folder called `final_v3`, with the main instruction file sitting at the top level. The developer expects to rename and nest everything before uploading it to the Claude API, as he did last season.

That step was a rule of the `skills-2025-10-02` beta of the Skills API, which requires the files of an Agent Skill to be inside a top-level directory whose name matches the Skill's `name`. Without that header, the API accepts an upload with `SKILL.md` at its root. Either layout ends up with the same stored paths.

One related field disappears as well. Beta version objects include `directory`, whose value always equals the Skill `name`, and current version objects have no such field. Code that displayed or compared `directory` can use the Skill's `name`, since the two never differed.